A teammate's branch of a web client would not compile on Farid's machine. The client receives its messages in the browser over server-sent events (SSE), and the compiler rejected two helper functions and three connection options as unknown.

The project was pinned to an older release of the TypeScript Claude Agent SDK. Version 0.3.267 added these two functions to the browser SDK's SSE transport:

```ts
getCcrEvent(query, message)
getSseLastSequenceNum(query)
```

`getCcrEvent` takes a query and a message, while `getSseLastSequenceNum` takes only the query. The same version added three SSE options: `fromSequenceNum`, `onCatchUpTruncated` and `onDeliveryUpdate`. All five additions belong to the browser SDK's SSE transport. Farid raises the project's dependency to 0.3.267 or later so that the branch has them available.